**Can a Managed Agents project reuse a browser driver through the SDK classes?**

Suppose a developer has written a Playwright driver and wants the Python or TypeScript SDK to check each `navigate` call against a URL policy before passing it on. That arrangement cannot be set up on Managed Agents, where the classes that provide it are not available, and the same holds for their desktop counterpart. The supported route is the Messages API, in beta. The classes in question are the browser and computer use SDK toolsets.